**Granting everything to a role without enabling each feature**

Building a broad role, such as a "Full Access" tier in a Claude Enterprise organization, doesn't require switching on every feature separately. Two options grant the whole set in a single step: "All capabilities" and "All generally available." A narrower role, like one that only adds Cowork, is built by enabling individual capabilities instead. Both approaches are found on the Capabilities tab of the custom role under Organization settings > Roles, and neither can unlock a feature the organization has disabled.